An accounting assistant runs a slow ledger import once per conversation. After the import finishes, the developer removes that tool from the request so Claude can't trigger it twice, and the next request fails with a 400 error.

The import ran as an async tool call on the Claude API: the application answered it with a running result and sent the outcome later as a late result. A tool used that way must keep its definition in every later request of the conversation, and the end of the call doesn't lift the requirement. Dropping the definition is what causes the 400 error.

Put the import tool's definition back in `tools` and leave it there. To stop Claude from calling the tool again, use mid-conversation tool changes, which serve that purpose, instead of deleting the definition.